Meetings of Model Context Protocol (MCP) working groups and interest groups have no fixed cadence, because Leads set each group's meeting frequency, format and duration. Two rules on access apply regardless of schedule. Every meeting must be open to all community participants, with no closed or organization-internal meetings, and every meeting must be published on meet.modelcontextprotocol.io at least 7 days in advance.